**Using a gcloud token to list a telemetry destination's workspaces**

The output of `gcloud auth application-default print-access-token` serves as the bearer token when a telemetry destination's workspaces are listed through Google Cloud (Anthropic managed). The URL carries the Google Cloud project, the `global` location and the destination's `tdst_...` ID:

```bash
curl https://claude.googleapis.com/v1/projects/$ANTHROPIC_GOOGLE_CLOUD_PROJECT/locations/global/claudeOrganization/invoke/v1/organizations/telemetry_destinations/$DESTINATION_ID/workspaces \
    -H 'anthropic-version: 2026-10-21' \
    -H "Authorization: Bearer $(gcloud auth application-default print-access-token)"
```

Everything after `claudeOrganization/invoke` is the path of the Claude API's List Telemetry Destination Workspaces endpoint.